**Q: My understanding is that running Token Weather costs nothing extra per turn and just mirrors the status line's numbers. Is that correct?**

Yes. The `context` figures that the Token Weather mod reads from `$.session.usage()` are the same ones the Claude Code status line shows, where they are named `total_input_tokens`, `context_window_size` and `used_percentage`. The call is free because the mod doesn't ask for a breakdown, which means no token-count request is sent. Token Weather also doesn't call a model itself. What it adds to the status line's figures is presentation: a weather icon and word, a chart of recent turns, and the amount the last turn added.